The database behind a food bank's donation-sorting agent lives in a container, and the developer has no SQL client on the host. After rotating a possibly leaked encryption key, they still need to replace the key that signs workers' tokens in self-hosted Claude Managed Agents, since the earlier key plus an old backup can sign them.

On Docker Compose, do it during the upgrade, right after the database backup, from the old Compose directory:

```bash
docker compose stop cma-server
echo "DELETE FROM store_config WHERE key = 'worker_token_key';" \
  | docker compose exec -T postgres sh -c 'psql -U "$POSTGRES_USER" -d "$POSTGRES_DB"'
```

On 0.15.0 or earlier, the service is named `cma-onprem`. Every server must be stopped before the delete. The new release creates another key when it starts.

If the upgrade is already done, stop running work first, use the running stack's directory throughout, and start the new release again afterward.